**Q: Just getting started with image tools on the Claude API. Am I supposed to work out which parts of a chart to enlarge, or does Claude do it?**

Claude does. In the Claude Cookbook zoom-tool pattern, you send the image with a zoom tool available, which crops a requested region and returns it magnified, and you let Claude decide when and where to use it. The pattern works because Claude sees the full image first, identifies the regions that need closer inspection, and re-reads them magnified.

Your prompt only needs to give the dimensions, the coordinate convention and a nudge such as "Use the zoom tool to examine any detail that is too small to read confidently." In the recipe's line-crossing demonstration, tuned for claude-fable-5, the model first requested the region (980, 230) to (1120, 360), then a tighter one, (1025, 270) to (1075, 320), before answering.